**Briefing: the Owkin plugin in the Claude marketplace**

Owkin is listed as a plugin in the Claude marketplace at claude.com/marketplace/plugins/owkin. The listing opens with a one-line description of what the plugin offers: "Interact with AI agents built for biology." Every claim below is Owkin's own, as made in that listing.

**The company.** Owkin says that it builds AI agents for biology with two goals: accelerating drug discovery and de-risking clinical trials.

**The agent.** According to the listing, the Owkin connector currently powers an agent named HistoPLUS. Its input is H&E slides (tissue slides stained with hematoxylin and eosin) drawn from the TCGA database (The Cancer Genome Atlas). HistoPLUS transforms those slides into what Owkin calls "granular, queryable insights." The listing uses the word "currently," so the pairing of the connector with HistoPLUS describes the offering as it stood when the listing was written.

**The research uses.** Owkin names three things that researchers can do with HistoPLUS:

1. Quantify distinct cell types.
2. Analyze complex spatial tumor microenvironments.
3. Validate hypotheses through cohort-level survival analysis.

The three names involved refer to different things. Owkin is the company that builds the agents and the name of the plugin, the Owkin connector is what powers the agent, and HistoPLUS is the agent that works on the TCGA slides.